A design system's ownership survives the move from standalone Claude Design (claude.ai/design) to Claude. The design system keeps its owner, and it keeps the people it was shared with. The exception is a design system whose owner has left the organization: in that case the organization's Primary Owner becomes the owner of the moved design system.